Tomasz builds internal tools for a publisher. Part of his process must happen in order, part could happen all at once, and the final text needs several rounds of improvement. He assumes he must pick one arrangement of AI agents and force everything into it.

He doesn't have to. Anthropic's article "Common workflow patterns for AI agents—and when to use them" (March 5, 2026) describes its three workflow patterns as building blocks rather than rigid templates, and says builders will often combine or nest them as requirements evolve. The three are:

1. Sequential workflows, for executing tasks in a fixed order
2. Parallel workflows, for running independent tasks across agents simultaneously
3. Evaluator-optimizer workflows, for outputs that need iterative refinement

Each solves specific problems and has tradeoffs around complexity, cost, and performance, so Tomasz can match a block to each part of his process.